**Read-only worker filesystem and agent memory**

*We run our own workers for a self-hosted Claude Managed Agents server and mount almost everything read-only. Now we want agents to remember things between sessions. Is that purely an API change?*

No, your workers need a change too. To keep memory across sessions, give each worker that you run yourself a writable `/mnt/memory` directory. In a mostly read-only setup like yours, that path has to be an exception.

The requirement matches the one for memory stores in self-hosted sandboxes, and it applies when you run your own workers. For the API side, the hosted guide to agent memory has SDK and CLI examples that call your server from a terminal where `ANTHROPIC_BASE_URL` and `ANTHROPIC_API_KEY` are set.